The Default Workspace gets no exemption from the Platform Zero Data Retention terms on Claude Platform. Acceptance turns on zero data retention (ZDR) access to the models the terms cover in each workspace that lacks 30-day retention, the Default Workspace included. Any of the vendor's customers sending requests there would get ZDR without Anthropic's approval. A vendor whose customers apply to Anthropic therefore separates traffic before accepting, unless it uses only a model for which Anthropic gave a later date.